**Making version control the place where Slack settings are decided**

Configuration kept in a repository only reflects reality if people aren't altering the live values by hand. For Claude's Slack channels that is a real risk, because a later edit in claude.ai or Slack overrides what the beta Claude Tag API stored earlier. A Claude Enterprise organization can cut out the majority of those hand edits, though not all of them, by using Claude Tag read-only mode.